A missing Discussions tab on a Model Context Protocol (MCP) SDK repository is normal, because most SDK and project repositories switch GitHub Discussions off and rely on Issues. Every such repository has an issue tracker and a Discord channel of its own. Two places mainly depart from the Discussions-off pattern: the registry and the modelcontextprotocol/modelcontextprotocol repository.